**Q: Never used prompt caching before. What's the least code I can add to an existing `messages.create` call in Python to get it?**

One keyword argument. Pass `cache_control={"type": "ephemeral"}` at the top level of `client.messages.create`, alongside `model`, `max_tokens`, `system` and `messages`. This is automatic caching, the recommended way to use prompt caching in the Claude API. It caches the last cacheable block in the request, so you do not need to annotate individual content blocks.

```python
response = client.messages.create(
    model="claude-opus-5-6",
    max_tokens=16000,
    cache_control={"type": "ephemeral"},  # the new line
    system="You are an expert on this large document...",
    messages=[{"role": "user", "content": "Summarize the key points"}]
)
```

Caching is a prefix match, so any byte change in the prefix invalidates everything after it. Keep the repeated context identical from call to call.